Internal XML tags appearing in visible replies from Claude Sonnet 5.5 can point to a leftover prompt line ordering the model not to think. Instructions of that kind make the stray tags more likely when the request runs with no up-front thinking. The remedy is to strip them from the prompt whenever the Claude API request uses the `between_tools` thinking type, written `thinking: {"type": "between_tools"}`.